Two people split a job at a software reseller: Marcus owns Salesforce, and Dee owns the Claude organization settings. Dee wants to send Marcus a single message listing everything she needs, so that she doesn't have to chase him three times.

For the Claude Tag Salesforce connector, her list has three items, two of them from the connected app (or External Client App) that Marcus created with the client credentials flow enabled:

* The app's **Consumer Key**, which serves as the client ID and is found on the app's **Settings** tab
* The app's **Consumer Secret**, which serves as the client secret
* The org's My Domain host, for example `yourcompany.my.salesforce.com`

Dee uses the key and secret in the Client ID and Client secret fields. The host goes into Allowed websites and is also part of the Token URL.